To see which Claude Code managed settings reach members who are in none of the RBAC Groups in `rbac_group_order` while `rbac_groups` mode is in use, a caller retrieves the default settings through Anthropic's beta organization API. The request uses GET on the following path:

```
GET /v1/organizations/claude_code/managed_settings/rbac_group_default
```

Anthropic's API reference titles this operation Get RBAC Group Default Claude Code Managed Settings.